**We run an MCP server plus our own OAuth server. A Claude Managed Agents grant has passed all our checks. What kind of token do we send back?**

Send a bearer access token, and restrict its audience to the `resource` value from the token request. In Claude Managed Agents, a workload authorization grant (beta, available by request) is the short-lived JWT that Anthropic posts to your token endpoint to identify an agent and its organization. That request also carries a `resource` parameter taken from your protected resource metadata. If the decoded value is `https://mcp.example.com/mcp`, the token you issue should be valid for that audience only. Issue it only when every verification check has passed.